A dozen times a day, Tomasz, a freight dispatcher, leaves his scheduling program, hunts for the right window and types a short question to Claude. By the time he returns he has lost his place.

Quick entry in the Claude desktop app removes the window hunt. It is a small Claude window that opens on top of whatever app he is in. On a Mac he double-taps Option and types the question. On Windows or Linux (beta), he presses the shortcut that he set in Settings.

If he prefers the mouse, he can click the Claude icon, which sits in the menu bar on a Mac and in the system tray on Windows. The Menu bar or System tray setting in Settings turns that icon on or off, so a missing icon is a reason to check there.